The `initial_events` supplied when creating a Claude Managed Agents (beta) session seed that session. If they are omitted, the create call only registers the session: no work starts and no sandbox (the container where the agent's tools execute) is provisioned. The sandbox comes up when the session first needs it. Session resources such as files and repositories are still resolved during creation, so a bad `file_id` surfaces on the create call either way.